**Just checking: if I never set `max_items` on `anthropic_beta_claude_tag_bundle_targets`, I get every result and not some default-sized batch, right?**

That's right. In this data source from the Anthropic Terraform provider (`anthropics/anthropic`, public beta), `max_items` is an optional Number that sets the maximum number of items to fetch. When it is unset, all items are fetched. Setting it to 0 has the same effect, so 0 means "fetch everything" and does not mean "fetch nothing". Give it a positive number when you want a ceiling on how many Bundle Targets, the Slack channel or workspace attachments of a Bundle, are fetched into `items`.